**`Cache-Control: no-store` on bootstrap responses**

`Cache-Control: no-store` is a response header that a Claude Desktop bootstrap server must set. The bootstrap server is the HTTPS endpoint that returns each user's configuration, and that configuration can include inference credentials. If the header is missing, a reverse proxy or CDN sitting between the app and the endpoint may cache one user's credentials and serve them to the next user. The reference Node.js handler sets it on its first line:

```js
export async function handleBootstrap(req, res) {
  res.set("Cache-Control", "no-store");
  // validate the token, authorize, return the profile
}
```